**Q: Region-specific disclosures in Anthropic's Privacy Policy: which section? My old notes point to Section 12.**

Check Section 11. Effective January 12, 2026, Anthropic consolidated its regional supplemental disclosures, the extra text written for residents of particular regions, under Section 11 of the Privacy Policy. Your notes probably date from an earlier layout: in the December 17, 2024 version, Section 12 held the Supplemental Disclosures for Residents of Brazil. Anthropic described the consolidation as one of two minor updates made that day. The other was a link to its new Consumer Health Data Privacy Policy.